`gcloud services list --enabled` lists the services enabled on a Google Cloud project, which makes it the way to verify service setup for Claude Models on Google Cloud (Anthropic managed). Run it with your own project ID in place of `my-project-id`:

```bash
gcloud services list --enabled --project=my-project-id
```

Look for two names in the result: `claude.googleapis.com` and `anthropic-managed-claude.cloudpartnerservices.goog`. Every project that calls this offering needs both.